**Tracing a finding back to its evidence**

Every count is paired with the filter behind it in a reconciled figures block, and every integrity flag comes with its name, count and example rows. Source freshness, coverage windows, per-entity rows in against rows joined, applied normalization rules and a one-line plant meaning for each finding appear too. If routings or actuals were read, readers also see both units on each time-unit flag, work centers lacking a cell and the arithmetic for each `probable_standard` row (actuals that probably repeat the standard), or else the routing tab named missing. Claude for Manufacturing's `data-consolidate` skill requires this in its data quality report.